A travel agency's developer has applied the recommended fix, but Claude still can't reach the booking system through the company's tunnel. The developer is about to paste a whole log file into an email.

For an MCP tunnel in Claude Enterprise, the place to escalate is the organization's Anthropic account team. Before sending anything, the developer reads through the log lines, since logs can contain sensitive data. The message then includes:

- the tunnel ID and domain
- the time the failure happened
- the output of the tunnel client's `doctor` command
- the reviewed log lines

On a Helm install named `mcp-tunnel`, `doctor` runs like this, with a pod name in place of `<pod>`:

```bash
kubectl -n mcp-tunnel exec <pod> -c tunnel-client -- \
  /tunnel-client doctor --config /etc/tunnel-client/config/tunnel-client-config.yaml
```